A freelance developer is quoting a fixed monthly fee for a landscaping firm's crew-scheduling agent. She plans to copy Anthropic's published cost comparison of Claude Haiku 4.5 and Claude Haiku 5.5 on Claude Managed Agents and call it the full running cost.

Those figures cover less than her quote needs. They come from one run per model, on October 7, 2026, over an Anthropic-internal set of 79 scripted tasks. They are token costs only, at list prices, priced request by request with 5-minute prompt caching, where repeated prompt content is billed as a cache read. Session runtime is excluded.

She can use the comparison to decide that Claude Haiku 5.5 deserves a trial. For the fee itself, she should run the firm's own scheduling tasks as Claude Managed Agents sessions, work out the cost per completed task, and account for session runtime separately from tokens.